**`max_edge` and `max_tokens` in the `resized_size` reference helper (Python)**

`max_edge` and `max_tokens` tell Anthropic's Python reference helper `resized_size` which image limits to apply: the longest allowed side in pixels and the visual token budget. Both default to 1568, the standard resolution tier. A Claude model on the high-resolution tier needs 2576 and 4784. Check the model's tier before calling the helper.

```python
import math

def resized_size(width, height, max_edge=1568, max_tokens=1568):
    def fits(w, h):
        return (
            math.ceil(w / 28) * 28 <= max_edge
            and math.ceil(h / 28) * 28 <= max_edge
            and math.ceil(w / 28) * math.ceil(h / 28) <= max_tokens
        )

    if fits(width, height):
        return (width, height)
    if height > width:
        resized_h, resized_w = resized_size(height, width, max_edge, max_tokens)
        return (resized_w, resized_h)
    aspect_ratio = width / height
    lo, hi = 1, width
    while lo + 1 < hi:
        mid = (lo + hi) // 2
        if fits(mid, max(round(mid / aspect_ratio), 1)):
            lo = mid
        else:
            hi = mid
    return (lo, max(round(lo / aspect_ratio), 1))

print(resized_size(1920, 1080))                                  # (1456, 819)
print(resized_size(1920, 1080, max_edge=2576, max_tokens=4784))  # (1920, 1080)
```